Prompt-requested JSON is the fallback on the Claude API when structured outputs, the feature that returns schema-matching JSON, can't be used. On tasks needing a few steps of working out, Claude Sonnet 5.5 then often reasons in the response text and puts the JSON last. The answer inside that JSON is usually correct. A parser that assumes the entire response is JSON will nevertheless fail on it.